**`claude_code.hook_registered`**

`claude_code.hook_registered` is the OpenTelemetry event that Claude Code logs at session start, once for every configured hook. A session with four configured hooks produces four of these events when it begins. Its intended use is inventory: it shows which hooks are active across a fleet of Claude Code installations. It complements `hook_execution_start` and `hook_execution_complete`, which are logged per execution rather than per configured hook.